**Q: I noticed Ebola came up in Cepheid's quote on Anthropic's life sciences page. Which test was the company talking about, and what does it pick up?**

The test is Cepheid's Xpert Hemorrhagic Fever test, which detects the Ebola Bundibugyo strain. Cepheid, a Danaher company, said in its testimonial on Anthropic's Claude for Life Science Teams page that it was relying on this test for the Ebola outbreak under way at the time. The wording is: "For the current Ebola outbreak, we're relying on our Xpert Hemorrhagic Fever test which detects the Ebola Bundibugyo strain." The same testimonial describes Cepheid's use of Claude as speeding up the drafting and refining of regulatory documentation for diagnostics in development.